A manufacturing engineer exports the list of process steps for each part from an ERP that uses its own column names. He wonders whether he must rename the columns before the file will be recognized.

The data-consolidate skill in Anthropic's Claude for Manufacturing plugin recognizes routing and operation actuals files by header signature, because column names vary by ERP while their meaning does not. Matching ignores case and folds punctuation as rung 3 of its normalization ladder does, where `PN-4471-B`, `PN_4471_B` and `PN4471B` collapse to one form.

His routing file must carry a part number, an operation sequence (such as `op_seq`, `operation` or `oper no`), a work center or resource, a setup time and a run time per unit. Routings usually also include revision, operation description, a time unit column, an as-of or effective date, and an outside-processing flag.